A referee reads proof.md alone, so a proof that points to query names, `.answer.md` files, summary.md, ledger.md, notes.md or index.md leans on material the referee cannot open. To catch this, the math-proof siege skill greps the finalized proof.md for such names. Any match leads to exactly one more launch of the finalize judge, asked to rewrite the document with every argument spelled out inside it. That rewrite is accepted as it stands, with no second grep, and state.md gains the note "standalone-check: resent". `/math-proof:siege` calls this the stand-alone check, part of step (i), finalize.